**Reporting a hole in a competition proof**

Reporting a flaw in a proof takes four items: Location, which quotes the problematic step; Pattern, which names the check that fired or says "other"; an explanation of why it breaks; and a fixability judgment of either "yes with X" or "no, fundamental". These accompany the verdict HOLE FOUND. The two alternative verdicts are HOLDS and UNCLEAR. This is the return format set for verifier agents by the math-olympiad skill in Anthropic's claude-plugins-official repository.